**When the initiating-coverage template talks about growth drivers, what time horizons does it use, and how is each driver written up?**

The Growth Outlook section, pages 20-22 of the initiating-coverage skill's report template in Anthropic's anthropics/financial-services repository, uses two horizons. Short-term growth drivers cover 1-2 years, and medium-term growth drivers cover 3-5 years.

Every major driver is then analyzed under four headings. Current State gives baseline metrics and current performance. Opportunity covers market size, company positioning and growth potential. Timeline & Milestones sets out expected progress over the near term (1-2 years) and medium term (3-5 years). Risks & Challenges describes what could prevent the opportunity from being realized.